**A thread stopped with a `session.error` whose message mentions a rate limit. Should I tell the agent to continue right away? This is a Claude Managed Agents workflow run.**

Wait a minute first. The server caps how much all of your organization's sessions do each minute, and a thread that meets the cap stops with a `session.error` on its own stream, with a message that names a rate limit. Once the minute has passed, ask the agent to continue.

Sessions with async tools behave differently: there the server retries a tool call that meets this cap instead. Because the cap covers the whole organization, the activity that used it up can come from sessions other than the one holding your workflow run (dynamic workflows, in beta).